An engineering manager is deciding whether to recommend a Claude plugin to her team of Vaadin developers, and she first wants to know exactly what is in it. The marketplace listing for Vaadin Skills names five skills:

- `aura-theme`, for Vaadin Aura theme CSS configurations
- `vaadin-browserless-testing`, for tests that run inside the JVM
- `vaadin-form-layout`, for forms, entity editors and data-entry views
- `vaadin-frontend-design`, for polished interfaces beyond the default theme styling
- `vaadin-usage-review`, for finding custom workarounds where an official Vaadin API or component exists

Four of the five names begin with `vaadin-`, and `aura-theme` is the exception. Besides the skills, the plugin includes the hosted Vaadin MCP server at mcp.vaadin.com for current documentation and API lookup. She can compare the list with the theming, design, form, testing and review work that her team does.